A freelancer marketplace summarizes client contracts with Claude Haiku 5.5. Most are a few pages long and cost very little, but the occasional giant master agreement costs more than its length alone would explain.

Claude Haiku 5.5 has two price levels on the Claude API, and the length of the prompt decides which one is charged:

| Prompt length | Per million input tokens | Per million output tokens |
| --- | --- | --- |
| 100,000 tokens or fewer | $0.10 USD | $0.50 USD |
| More than 100,000 tokens | $0.50 USD | $2.50 USD |

The second row is called long-prompt pricing. A prompt of exactly 100,000 tokens still gets the lower rates. The output rate also depends on prompt length, so the summary of a giant agreement is billed at $2.50 USD per million output tokens, while the summary of a short contract is billed at $0.50 USD.